Migrating an old forum's posts involves long import commands, and the community manager wants the assistant to see her follow-up notes while an import is still going. The developer looks for a switch to flip on the run already in progress.

The relevant Claude Managed Agents setting is `async_tools`, which lets the agent keep working and read messages while its tool calls run. It is off when omitted, and it is create-only, so the existing session cannot gain it. The developer has to set it on a new session, shown here in TypeScript:

```ts
const session = await client.beta.sessions.create({
  agent: agent.id,
  environment_id: environmentId,
  async_tools: { type: "enabled" },
});
```

Enabling it also changes how the client answers calls. He should learn the async tools rules for answering calls, and check his call-handling code against them, before turning the option on.